A small publisher's Python job turns book chapters into back-cover blurbs with Claude. One broad `except` clause prints "something failed" for every exception, while blurbs that end mid-sentence pass through unnoticed.

With the Anthropic Python SDK, these need two separate checks. A truncated blurb is a successful Claude Messages API response, so it shows up in `response.stop_reason` and raises nothing. A failed request, with a 4xx or 5xx status, is caught as `anthropic.APIStatusError`, and `e.status_code` says which failure occurred, for example 429 for an exceeded rate limit or 500 for a server error:

```python
client = anthropic.Anthropic()

try:
    response = client.messages.create(
        model="claude-opus-5-6",
        max_tokens=1024,
        messages=[{"role": "user", "content": "Write a back-cover blurb."}],
    )
    if response.stop_reason == "max_tokens":
        print("Response was truncated")
except anthropic.APIStatusError as e:
    match e.status_code:
        case 429:
            print("Rate limit exceeded")
        case 500:
            print("Server error")
```